# How to Evaluate Models for Metadata Generation: Scribd's Approach

Scribd, Inc. had to pick a model to write metadata, such as document descriptions, for a very large library of user uploads. The steps below follow the process described in Anthropic's case study of the company.

1. **Scope the project and test core abilities.** Scribd began with careful scoping and experimentation under John Strenio, a Data Scientist on its Applied Research team. "We started by testing language capabilities and summarization abilities across various models," he recalled.

2. **Expect evaluation to be hard.** Strenio named judging the quality of both the models and the prompts as one of the difficulties of the experimentation phase.

3. **Have people judge the output.** Scribd conducted extensive human-led evaluations. Its content operations department carried much of the job of assessing the generated metadata.

4. **Shift criteria as the field narrows.** Once fewer options remained, Scribd's focus turned to scaling, cost and throughput, the amount of work processed in a given time.

5. **Choose on the combination.** Scribd, Inc. had explored other options, open source alternatives among them. It settled on Claude for quality, cost-effectiveness and scalability taken together. Strenio said Claude "was the right mix of everything," was competitive in the experiments, and could perform a large volume of inference (running the model to produce outputs) in a very short time.

6. **Capture the method for reuse.** At the time of the case study, Scribd, Inc. was developing a playbook from its AI-generated metadata work that could be applied to other metadata types and other content enhancements.